After reviewing her contractor list, Ana, who runs a bakery, asks Claude to go ahead and send the forms to the government so she can cross it off.

Under the tax-season-organizer skill in Anthropic's small-business plugin, Claude does not file anything. The skill's output is prep material, and filing is out of scope.

That framing is written into every deliverable the skill produces, whether a quarterly estimate or a 1099 package. Each one opens with the line "Prepared for review by your accountant — not tax advice." The skill requires this in the document header, not just in chat, so the statement is on the document itself when Ana hands it to her accountant.